**Capital Structure sub-table in the S&P Global equity research tear sheet**

Capital Structure is a separate two-column Metric | Value sub-table that the S&P Global tear-sheet skill places directly below the Financial Summary, with no extra spacing between them. It shows only the most recent fiscal year:

| Metric | FY[latest] |
|---|---|
| Total Debt | $XXM |
| Cash & Equivalents | $XXM |
| Net Debt | $XXM |

The skill says not to append these rows to the 3-year table, because blank cells in prior-year columns look like missing data. The format matches the Corp Dev and IB/M&A tear sheets.